**Replace: updating an uploaded file in a Claude Code project**

**Replace** is the choice that updates a file already uploaded to a Claude Code project. Uploads are copies, so editing the file on your computer afterward doesn't change what the project holds. Upload the file again, and when asked about the existing name, choose **Replace**. Files for threads to read are added after creation in the project's **Context** tab. Projects are in public beta on Pro, Max, Ultra, Team, and Enterprise plans.